**Q: Checking `usage` on a one-line Claude API prompt, I see far more input than I typed. We register a big set of tools. Any fix short of deleting some?**

Your tool definitions are part of that input. Everything in a Claude API request counts toward the context window, the model's working memory for the request. That includes the system prompt, every message and the definitions of your tools, so a large tool set occupies space before the conversation has started.

Deleting tools isn't the only remedy. One option is the tool search tool, which lets you defer tool definitions and so reduces the context that the definitions consume. To compare setups before sending anything, estimate the request with the token counting API.